**Reply to a Colleague: "Can I Trace an Alert Back to What Claude Code Did?"**

You asked whether a SIEM alert about a developer can be followed through the Compliance API to that person's Claude Code work. It can in part, and the limits differ at each step.

The first step is the join. `Activity` records from the Activity Feed can be matched to SIEM data by person (`actor.user_id`, `actor.email_address`), by client (`actor.ip_address`, `actor.user_agent`), and by time (`created_at`). You will get resource events from this, with no prompt or response text.

For content you need a session transcript, and whether one exists depends on how Claude Code was run. Transcripts are not captured for:

- sessions authenticated with a Claude Console Developer API key;
- sessions routed through Amazon Bedrock, Google Cloud, or Microsoft Foundry;
- Claude Code cloud sessions, which run on cloud infrastructure and include cloud scheduled tasks (formerly routines). The exception is a cloud session that belongs to a project in the new projects experience, where coverage is in beta.

More broadly, Claude Console and Claude API workloads authenticated with an API key expose no message content through the Compliance API. Flagged messages from the Safety Cases API are the single exception.

Suppose the developer ran a local session, meaning one on their own machine while signed in with a Claude Enterprise account. The transcript reflects only the requests that reached the Claude API, so anything on the laptop that never reached the API is missing. You will also find no thinking blocks and no tool definitions, and that holds for remote transcripts as well as local ones.